**Q: I've run infrastructure budgets for years, and I assumed businesses would steer AI toward the cheapest tasks to keep token spend down. Isn't that what usage shows?**

No, the data pointed the other way. Anthropic's 2025 Economic Index found that the most expensive tasks had the highest usage rates. Businesses were deploying AI where model capabilities were strong and where automation created real economic value. The 2026 State of AI Agents Report summarizes the finding as "Capability matters more than cost." For technical decision makers, the report says, this suggests that the return-on-investment (ROI) calculation should focus on business outcomes, not token costs. The usage pattern is the Index's finding, while the ROI advice is the report's reading of it.